A consulting firm's internal search tool already collects transcripts of Claude sessions that run on staff laptops. Its developer now also wants the Cowork sessions that consultants begin from a phone or on the claude.ai website.

Those sessions come from the Compliance API's remote session endpoints, which cover Cowork sessions started on claude.ai web or mobile. They arrived on August 3, 2026, in beta for Claude Enterprise organizations, and have been out of beta since August 26, 2026.

```
GET /v1/compliance/apps/sessions/remote
GET /v1/compliance/apps/sessions/remote/{session_id}/messages
```

The first endpoint lists sessions, and the second returns the transcript of one session. No new credential is needed. The remote endpoints and the local ones under `/v1/compliance/apps/sessions/local`, which cover sessions on users' machines, both use the existing Compliance Access Key with the `read:compliance_user_data` scope.